Someone looking for practical examples of Claude applied to research, writing, coding, analysis, or everyday tasks can browse them in one place, whether that person works alone or as part of a team. That place is on the Claude Academy site: the page titled "Use cases", at the address academy.claude.com/use-cases.